Tools from a self-managed Model Context Protocol (MCP) client must become Claude API tools before the Anthropic SDK's tool runner, which executes tools automatically, can use them. The client-side helper for that conversion is named differently in each language:

- Ruby: `Anthropic::Mcp.tools(tools, mcp_client)`
- PHP: `BetaMcp::tools($tools, $mcp)`
- Java: `BetaMcp.mcpTools(tools, mcpClient)`
- Go: `mcp.NewBetaTools(tools, session)`
- C#: `BetaMcp.ListToolsAsync(mcpClient)`
- TypeScript: `mcpTools(tools, mcpClient)`

Python's version converts one tool per call for `client.beta.messages.tool_runner()` and is called `async_mcp_tool(tool, mcp_client)`.